# Questions and Answers: Skip Mode and Site Permissions in Claude in Chrome

**If I pick "Skip all approvals," does a safety check still review what Claude does?**

No. "Skip all approvals" is one of three permission modes in Claude in Chrome, alongside "Manually approve" and "Automatically approve." In Skip, nothing checks Claude's actions automatically, and Claude doesn't pause to ask. The per-action safety review belongs to "Automatically approve."

**When is Skip appropriate?**

Only when you completely trust everything the task involves: every action, connector, file, app, and so on. If any one of them is in doubt, use another mode.

**I'm in Skip, so why did Claude ask before using a connector tool?**

That tool is probably set to "Always ask," which is the exception to Skip's behavior. Claude is built to ask before each use of a connector tool with that setting, even in Skip. There is a caveat for scheduled work: a scheduled task may finish without it.

**Do I manage access to individual websites from the mode menu?**

No. The modes are in the drop-down menu on the chat input, while site access is managed in the extension settings. Click the Claude extension icon, click the three dots in the upper right corner of the side panel, and choose "Extension settings," which opens the Permissions page.

**What can I do on the Permissions page?**

It supports three tasks. You can see your permission history, revoke permissions for specific websites, and review the sites that have "always allow" status, which are listed under **Your approved sites**.

**Which plans does this cover?**

Claude in Chrome is available on Pro, Max, Ultra, Team, and Enterprise plans.